**Our codebase sanitizes input in a shared helper before it reaches calls that look scary on their own. Every scanner I've tried flags them. Does the Claude Code security-guidance plugin handle that any better?**

Its commit and push review is built for this case. When Claude runs `git commit` or `git push` through its Bash tool, the plugin launches an agentic review that reads surrounding code, including callers, sanitizers, and related files, and decides whether a finding is real before reporting it. That added context keeps false positives low on patterns that seem dangerous in isolation but are safe in your code.

The agentic review requires Python 3.10 or later. The per-edit check is different: it is a plain string match with no model, so it can still warn on the pattern.